**Q: Just starting out. Inside a `limited` sandbox I can look at my session's resources and remove one. Can I count on adding one the same way?**

No. In Claude Managed Agents (beta, header `managed-agents-2026-04-01`), the restrictions for `limited` cloud sandboxes leave requests that read or delete session resources alone when the key belongs to the session's organization. Two related calls are restricted: adding a file to a session and rotating a repository's token. Each returns 400 with the session's organization's key, and 400 or 403 with a key that another organization owns. These errors reach sandboxes in stages from December 14, 2026, which means an add-file call that works for you today still needs to move out of the sandbox.